**Q: Why did Emergent pick Claude over other models?**

Emergent tested leading proprietary models and open source options for its coding agents. According to Anthropic's case study on the company, which does not name the Claude version tested, Claude proved substantially better on the dimensions that mattered most to Emergent. Three results are reported. Instructions given once remained consistent throughout entire projects. Command execution showed high accuracy in tool-calling syntax and in multi-step workflows. Claude also consistently generated full code files spanning 500+ lines without truncation, meaning the files were not cut short.